Rosa maintains a recipe-scaling service that has called the Claude Messages API (`POST /v1/messages`) for a long time without changes. While reviewing a config file, she finds `claude-opus-4-5` in one place and `claude-opus-4-5-20251101` in another, and she wonders how long either will keep working.

Both model IDs are deprecated and reach end-of-life on January 22, 2027. The dated ID gives her no extra time, because it carries the same deadline as the short one. The recommended migration target for both is `claude-opus-5-5`, so Rosa changes the `model` field in each request before that date:

```json
{
  "model": "claude-opus-5-5",
  "max_tokens": 1024,
  "messages": [{"role": "user", "content": "Scale this recipe to 12 servings."}]
}
```

More information on the retirement is at https://docs.anthropic.com/en/docs/resources/model-deprecations.